**When a task calls for experts, isolated histories or simultaneous work**

Three needs in an agent project point to the same Claude Agent SDK feature. A developer may want a part of the job handled by a domain expert. They may want that part to run with a conversation history and tool set apart from the main agent's. Or they may want several aspects of the problem worked on at the same time. Specialization, separate context and parallelization are what subagents provide. A main agent reaches them with the Agent tool, which a Python project enables by placing `"Agent"` in `allowed_tools`.